**Identity and signing for a Zoom Cobrowse SDK integration**

An integration built on the Zoom Cobrowse SDK needs one value for SDK identity and another for SDK auth signing. In the Cobrowse SDK skill of the Zoom plugin for Claude (`partner-built/zoom-plugin` in `anthropics/knowledge-work-plugins`), these two needs map to two environment variables, and neither is optional. Identity is carried by the `.env` key `ZOOM_SDK_KEY`. Auth signing relies on the `.env` key `ZOOM_SDK_SECRET`. Of the three standard keys in that skill's table, these two are the ones marked as required.